**Q: How many Claude Tag Bundles per org?**

The cutoff is 400. When an organization already has 400 or more Bundles, the beta Create Bundle request of the Claude Tag API (`POST /v1/organizations/claude_tag/bundles`) returns HTTP 400. The error code for hitting the limit is `bundle_limit_exceeded`, which you read from `error.details.error_code` in the response body. Check that code and not only the status, because the endpoint also uses 400 for errors about customer-managed encryption keys. A Bundle is a named set of access that Claude can use in a Slack channel or workspace, and deleting one is possible only in claude.ai.